**No Kubernetes here, just Docker Compose. Quick way to check the Claude Enterprise MCP tunnel's connection?**

From the install's deployment directory, filter the `tunnel-client` log:

```bash
docker compose logs tunnel-client | grep -E "relay authenticated|at capacity"
```

A good result has `relay authenticated` lines, the sign that Anthropic accepted the connect token, and those lines list your route names. It also has no `at capacity` line. Empty output in the first seconds calls for a second run of the search. Keep in mind that these lines can't prove a current connection or a correct domain and certificate; a tool call through a connector is the next test. On a research preview tunnel, this check applies from release 3.0.0 onward.